**A conversation about idle minutes on Claude Fable 5.1**

"Our analysts take six or seven minutes between questions," Priya said. "The 5-minute prompt cache lapses. Do we buy the 1-hour duration?"

Tomas asked which model. On hearing Claude Fable 5.1, he suggested keeping the short cache warm. Fable 5.1 and Claude Fable 5.2 read the cache at 0.025x the input price, so refreshing is the better choice while pauses last minutes. In Anthropic's Fable 5.2 measurements, refreshing cost about 4.5% to 19% less than the 1-hour cache, with 10% of turns paused and with a 6-minute pause before every turn. The 1-hour cache won only with a 45-minute pause before every turn, by about $0.12 USD on a session of 5 bug reports. It becomes the right pick when pauses near an hour and few go beyond.

"And a refresh is what?"

"The previous Messages API request again, with `max_tokens: 0`. It extends the entry's life, returns no output, and costs little more than the read. Anthropic's tests confirmed the refresh on Fable 5.1, and on Claude Opus 5.5, Claude Sonnet 5.5 and Claude Haiku 5.5. Send it within 4 minutes of the previous request's start, because the lifetime counts from there, and repeat every 4 minutes until a turn arrives or the session closes. After expiry, the next request of any kind pays the write price."

Priya mentioned thinking. The default adaptive thinking on both Fable models is accepted, Tomas said, but `thinking.type: "enabled"`, structured outputs or a forced tool choice gets the request rejected, and those workloads should use 1 hour. A request carrying the top-level `compaction` parameter is rejected too, so a compaction-on-demand request is never the one to replay.